**Q: Our paperwork is a mess, honestly. Can Claude help sort the files we have in Legistry, and can it write new contracts too?**

It can help with both. For existing documents, the Legistry connector lets Claude search, read and name three kinds of files: receipts (Belege), contracts (Verträge) and official notices (Bescheide). For new documents, Claude can draft employment contracts (Arbeitsverträge), loan contracts (Darlehensverträge) and management contracts (Managementverträge), along with shareholder resolutions (Gesellschafterbeschlüsse). You might have Claude find an official notice, read it and give it a clear name, then draft a loan contract for your GmbH or UG. Reading needs no confirmation, and Claude asks for permission before each change.